**`$.http.stream` and new `$.http.fetch` options**

`$.http.stream` lets a mod (plugin code that extends Claude Code) read a response body as it arrives. It was added in Claude Code 2.1.333 on November 30, 2026. The same release extended `$.http.fetch` in three ways: request bodies could be given as `{ base64 }`, `timeoutMs` accepted up to ten minutes, and `redirect: "manual"` became available.